To keep a plant profile or a rate for later runs, whether on onboarding's yes or when a value is written back later, a Claude for Manufacturing skill starts by writing the files at `profile_path` and `rates_path`. On a first save it renders each one with `plant_setup.py`, adding `--kind rates` for the rates file, reads any existing page, publishes, reads the file back and repeats `saved`'s line verbatim. Otherwise it follows `install`'s `after_any_change`. A person who wants no pages can answer "yes, folder only", and a Cowork user is then told that the files survive only for the current task.